A workspace on the Claude API cannot get past its organization's rate limit through an override. When the two numbers differ, enforcement follows whichever is lower, because the organization limit keeps applying. An override above the organization's figure is still saved, but the organization's figure is what takes effect in that case. This is how values behave when written with the Set Workspace Rate Limits endpoint, `POST /v1/organizations/workspaces/{workspace_id}/rate_limits/{rate_limit_id}`.